A data analyst named Lucía has just pointed Claude Code at Anthropic's skills collection and now wonders what to select. She prefers choosing from menus to remembering long commands.

She registered the anthropics/skills repository as a Claude Code Plugin marketplace with this command:

```
/plugin marketplace add anthropics/skills
```

Skills are folders of instructions, scripts and resources that Claude loads dynamically, and the marketplace offers them in sets. To install a specific set, Lucía makes four selections in order:

1. Select `Browse and install plugins`.
2. Select `anthropic-agent-skills`.
3. Select `document-skills` or `example-skills`.
4. Select `Install now`.

The third step is the only real choice, since it decides which of the two sets gets installed. After the installation, she can use a skill from that plugin by mentioning it in her request to Claude Code.